To compare attainable topics without mixing provider scales, the Keyword Research Skills plugin from Automations.app includes a skill that judges how feasible ranking is. It combines two kinds of input, vendor keyword difficulty and evidence from local search engine results pages (SERPs). In the plugin's Claude marketplace listing, this skill appears as `keyword-difficulty`.